**Briefing: thinking summaries on Claude Opus 5.6 and Claude Sonnet 5.6**

On Dec 21, 2026, Anthropic published a changelog entry titled "Thinking summaries no longer stream on Claude Opus 5.6 and Claude Sonnet 5.6." The entry is listed for API accounts, so it concerns developers whose software calls these two Claude models through Anthropic's API.

Three terms explain the change. Streaming means that output reaches the calling application piece by piece instead of in a single delivery. A thinking block is a portion of the output that holds Claude's thinking, separate from the response text. A thinking summary is a summary of that thinking.

According to Anthropic, each thinking summary on Claude Opus 5.6 and Claude Sonnet 5.6 now arrives all at once, at the point when its thinking block finishes. An application therefore receives a summary as a complete unit and does not see it build up gradually.

The change has two limits. The first concerns the kind of output: only the thinking summaries stopped streaming, and response text on both models still streams. The second concerns the models. Anthropic named Claude Opus 5.6 and Claude Sonnet 5.6 and stated, "Earlier models don't change." A developer whose application uses only earlier Claude models is not affected by the Dec 21, 2026 announcement.